# The ConfigChange hook event in Claude Code

Hooks are user-defined handlers that Claude Code runs automatically at specific points in a session. The `ConfigChange` event runs when a configuration file changes while a session is under way. It has two uses: auditing settings changes, and blocking the reload that follows a change. The second use has an exception, because changes to `policy_settings` can't be blocked.

## Configuration sources

A matcher narrows a hook to one kind of occurrence. For `ConfigChange`, it filters on the configuration source:

| Matcher | What changed |
| :- | :- |
| `user_settings` | `~/.claude/settings.json` |
| `project_settings` | `.claude/settings.json` |
| `local_settings` | `.claude/settings.local.json` |
| `policy_settings` | `managed-settings.json` or a file in `managed-settings.d/` |
| `skills` | A Markdown file in the user or project `.claude/skills/`, `.claude/commands/`, or `.claude/agents/` folder |

The name `skills` is narrower than its coverage, since command and agent files fall under it too.

## Input

Besides the common input fields, the hook receives `source`, which names the type of configuration that changed, and optionally `file_path`, the path of the modified file:

```json
{
  "session_id": "abc123",
  "transcript_path": "/Users/.../.claude/projects/.../00893aaf-19fa-41d2-8238-13269b9b3ca0.jsonl",
  "cwd": "/Users/...",
  "hook_event_name": "ConfigChange",
  "source": "project_settings",
  "file_path": "/Users/.../my-project/.claude/settings.json"
}
```

A handler should not assume one run per file. When several skill, command, or agent files change together, as happens on a Git branch switch, the hook can run once for the whole group. In that case `file_path` names either one of the files or the folder that contains them.